**Can I look up a Claude Managed Agents vault by its name?**

*My vault is called "Example vault". I assumed I could drop that name into the retrieve URL. Is that how the lookup works?*

No, the URL expects the identifier. The beta Retrieve a Vault endpoint of the Claude API, `GET /v1/vaults/{vault_id}`, has exactly one path parameter: `vault_id`, a string holding the unique identifier of the vault you want. A name like "Example vault" appears in the `display_name` field of the response, while the identifier is a value such as `vlt_011CZkZDLs7fYzm1hXNPeRjv`. For that vault, the request path would be `/v1/vaults/vlt_011CZkZDLs7fYzm1hXNPeRjv`.